`client.Messages.New` sends a request from an Anthropic Go SDK client that authenticates through a SPIFFE token provider, a function supplying the workload's signed identity token. It takes a context and `anthropic.MessageNewParams`, here targeting Claude Opus 5.6 with `MaxTokens` of 1024. The loop over `message.Content` prints the first text block:

```go
message, err := client.Messages.New(ctx, anthropic.MessageNewParams{
	Model:     anthropic.ModelClaudeOpus5_6,
	MaxTokens: 1024,
	Messages: []anthropic.MessageParam{
		anthropic.NewUserMessage(anthropic.NewTextBlock("Hello, Claude")),
	},
})
if err != nil {
	panic(err)
}
for _, block := range message.Content {
	if textBlock, ok := block.AsAny().(anthropic.TextBlock); ok {
		fmt.Println(textBlock.Text)
		break
	}
}
```